"Combinations by configurations" is a part that the measured latency search adds to the standard latency-optimization report for a Claude API workload. A combination is a set of changes switched on together, and a configuration is one choice of model, effort and thinking. This part includes what the first pass dropped, the number on which each drop was made, and what was left out. A pass is an interleaved run of configurations over the same eval tasks.